`customID` and `params` are the two keys of a request entry in a Message Batch built with the Claude API PHP SDK. A Message Batch is a set of message requests submitted together. The `customID` value identifies the individual request, such as `'req-1'`. The `params` value is a nested array of message parameters, such as `model`, `maxTokens` and `messages`.

```php
[
    'customID' => 'req-1',
    'params' => ['model' => 'claude-opus-5-6', 'maxTokens' => 1024, 'messages' => [...]],
]
```